To have Claude Code start a hook script directly, with no shell launching it, the hook's entry in the settings file needs one small addition. Next to `"type": "command"` and the `command` path that points at the script, the entry carries an empty list under the key `args`. A release gate registered as a `PreToolUse` hook in `.claude/settings.json` can be written this way, using the following line:

```json
"args": []
```